The `seo-ai-visibility` skill's catalog refresh, in Anthropic's Small Business plugin, tells Claude to run its scoring pass over the entire store catalog first, before writing anything. The stated reason is that "The owner needs to see the size of the problem." The skill's sample scan shows the kind of overview this produces: of 412 products, 318 (77%) are missing an SEO description, 287 (70%) have missing or duplicate alt text, and only 41 (10%) are fully complete.